Name matches in a `tool_addition` block are resolved by comparing definitions. Under the Claude API beta `inline-tools-2026-09-15`, this block defines a tool inside an appended `role: "system"` message. If the name already exists and the description or schema has changed, the new definition takes over from that message onward. If the definition is identical, nothing changes, which makes the block safe to resend on a retry. A name reused for a different type of tool is the exception and returns a 400.